Checking for label leakage means searching everything visible to the model under test for the expected answer or a near-paraphrase of it. In an eval of a Claude application, the places to inspect are the prompt, the few-shot examples, the system message, tool descriptions and any file that an agent can read. Few-shot setups deserve particular attention, as leakage is common where the examples were copy-pasted from the golden set, the collection of reference answers.